**Pass criteria for a backup test**

*Writing an acceptance checklist for backups of self-hosted Claude Managed Agents. What counts as "pass"? I planned on a maintenance window and a smoke test against the loaded copy.*

You can remove both items. A backup passes if it loads into a second database with no error, and your live deployment keeps running while you do that. Delete the second database afterward.

The smoke test is the risky part, because it means starting a server on the second database. That server would run the backup's unfinished turns again and call your inference provider and MCP servers. If you use the Files API, it could also delete your stored files. Make the error-free load the whole test.